A client of a freelance developer hears that a newer web lookup version exists and asks whether his wine-pairing chatbot, built on `web_search_20250305`, is about to break. He also wants to try a different Claude model next month.

The newer version doesn't break it. Most Anthropic-provided tools carry a `_YYYYMMDD` suffix in their `type`, and Anthropic releases a new one when the tool's behavior, schema or model support changes. Older versions remain available so that existing integrations keep working. The chatbot can stay on `web_search_20250305` even though `web_search_20260209` and `web_search_20260318` exist.

The model change deserves a check, because supported models vary by tool and by tool version. The freelancer can use the Models API to check from code whether a model accepts web search or code execution.